**AWS redirected me to `platform.claude.com` when I signed in to Claude Platform on AWS. Did I end up in the wrong product?**

You're in the right place. Claude Platform on AWS uses the standard Claude Console at `platform.claude.com`. To confirm, look at the bottom-left of the sidebar: after you sign in from the AWS Console, an **Account managed by AWS** indicator appears there, and the Console scopes to your Claude Platform on AWS organization.

From there you get usage analytics, cost breakdowns, rate limit visibility, and workspace management. It also has pages for managing files, Agent Skills, and batch jobs, along with Claude Managed Agents resources: agents, sessions, environments, credential vaults, memory stores, and webhooks.